**One request or a pipeline?**

For most multistep problems, Claude works through the steps itself using adaptive thinking and subagent orchestration, according to Anthropic's guidance for current models such as Claude 4.6 and later. The answer changes when you have to look at what a middle stage produced, for instance an outline before the full report, or when the stages must follow a structure your application dictates. Sequential API calls, one per step, meet those two needs; the technique is called explicit prompt chaining.